Claude Cowork is the primary tool at Blank Metal, an AI-native engineering firm, according to Chief Revenue Officer Elli Rader in an Anthropic customer Q&A. The team uses it for client-facing deliverables, internal workflows and daily tasks. Rader described two other Claude products with separate roles. Claude Code is where the developers work, and she said it powers around 90% of the work on the engineering side across internal projects and client builds. The API is what gets deployed for client implementations.